**Do I have to restart the conversation to give Claude more tokens when the user adds "and update the docs too"?**

No restart is needed. Task budgets (Messages API beta, header `task-budgets-2026-03-13`, supported models such as Claude Opus 5.6) can change partway through a task. Send a new `task_budget` in the top-level `output_config` of the next request. In Python:

```python
output_config = {
    "effort": "high",
    "task_budget": {"type": "tokens", "total": 128000},  # previously 64000
}
```

Java and PHP call these `taskBudget` and `outputConfig`; C# and Go use `TaskBudget` and `OutputConfig`.

The change has a prompt caching cost. The budget is part of the rendered prompt, so the new value won't match cache entries that were created under the old one.